**`estimated_overage_spend` and `attributed_list_price` for non-Anthropic skills**

`estimated_overage_spend` and `attributed_list_price` are spend fields in Get Skill Usage, an endpoint of the Claude Enterprise Analytics API. After the November 20, 2026 session change reached a chat, the API did not get the names of some skills that Anthropic did not make, such as an organization's own. Spend for those skills could omit such chats: the first field could be lower, and the second could be lower or `null`. In List User Activity, `distinct_skills_used_count` could also be lower when added across `chat` and `sessions`.